`@path` is the notation that the `ant` CLI, Anthropic's terminal client for the Claude API, uses for file inlining. When a string field of a request carries an `@path` reference, `ant` places the contents of that file into the field. File inlining is one of the features that distinguish `ant` from `curl`, along with typed flags, `--transform` queries and automatic pagination.